**Q: New to this. I want to talk through career options with Claude, but what do I even say first?**

Claude Academy's "AI in career planning" lesson (AI Fluency for Students) gives three setup steps. Share your academic background and any work experience; if you wrote a background document in lesson 1 of the course, you can reuse it. Explain that you're exploring career options and want help researching and reflecting. Then stress that you want to discover what's right for you, not have the AI decide. An opening message might read: "I'm a second-year biology student who has worked part-time in a café. I'm exploring careers and want your help researching and reflecting. I want to find what fits me, so please don't choose for me."